A developer with a claude.ai login can have cloud sessions reach Anthropic directly even on a machine restricted to the organization's LLM gateway. If that developer also lacks a gateway credential, voice dictation audio can take the direct path too. Version checks and telemetry do likewise until nonessential traffic is turned off. These are examples of what remains outside the gateway when Claude Code's `allowedProviders` key permits only the endpoint at `ANTHROPIC_BASE_URL`, a setup that needs Claude Code v2.1.285 or later.